**How to turn on Claude Tag read-only mode**

Read-only mode is an organization setting that blocks most manual changes to Claude Tag in claude.ai and Slack. It is meant for teams that manage settings through the Claude Tag API, a beta API for Claude Enterprise organizations only. Enabling it is a task for an organization owner.

1. Find an organization owner and ask them to open claude.ai.
2. Have them go to Claude Tag's **Slack** page and select the **Advanced** tab: https://claude.ai/admin-settings/claude-tag/channels/slack?scopeTab=advanced
3. Have them turn on **API / Terraform read-only mode**.

The label is easy to misread. The setting does not make the API or Terraform read-only. It constrains people, and each Claude Tag API endpoint gives the same response with the mode on as with it off.

This step cannot be scripted, because the API has no endpoint for reading the mode and none for changing it. An owner who needs to confirm its state, or to switch it off, returns to the same **Advanced** tab.

Before the owner enables it, tell the people who administer Claude Tag what will stop working for them. Among the refused actions are setting up a channel or removing one in claude.ai's administrative settings, and disconnecting a Slack workspace in claude.ai. The owner is not exempt: the refusals apply to owners as they do to anyone else.